For $1 per million input tokens and $5 per million output tokens, a batched workload on the Claude API can run on any of three Sonnet models: Claude Sonnet 5, Claude Sonnet 5.5 or Claude Sonnet 5.6. A rate of $1.50 per million input tokens and $7.50 per million output tokens is what Claude Sonnet 4.6 costs instead. These prices hold for requests sent through the Message Batches API.